On Monday morning an orchestra's developer learns that the service approving staff requests to Claude failed throughout the weekend. Its access log shows errors at first and then no incoming calls at all, although colleagues kept using Claude.

That silence matches the circuit breaker in Inference hooks, the Claude Enterprise feature that consults an organization's AI security server for allow or deny verdicts. Sustained failures attributable to the server trip the breaker. Anthropic then stops contacting the server and applies the organization's failure handling setting to every request. The setting has two possible values: block the request, or allow it without inspection. Since colleagues were not stopped, the orchestra's was set to allow, so requests in that period went uninspected.

The developer's job is to repair the service. The breaker can reset automatically when the server returns verdicts again.